**Q: New paralegal here. What are the bracketed labels on citations in the claude-for-legal IP clause memo, and can I tidy them away?**

Leave them in place. The `/ip-clause-review` skill in Anthropic's ip-legal plugin says never to strip or collapse these tags. They show where each cited statute, regulation, case or treatise came from:

- `[Westlaw]`, `[statute / regulator site]` or the MCP tool name: retrieved from a legal research connector.
- `[web search — verify]`: found by web search.
- `[model knowledge — verify]`: recalled from training data.
- `[user provided]`: taken from the counterparty draft or house files.

According to the skill, citations tagged `verify` carry higher fabrication risk and should be checked first.